An insurance-quote chat lets customers fix mistakes. When someone says "actually, the car is a 2019," the backend finds their earlier message, overwrites the year, and resends the conversation to the Claude API. Replies after each correction are slow to begin.

The overwrite is a likely cause. With prompt caching, an edit to anything already sent can restart the cache, so the call no longer skips reprocessing that content and time to first token rises.

Conversation history should be append-only: earlier messages stay exactly as they were sent, and anything new goes at the end. The backend leaves the wrong year where it is and adds the customer's correction as the latest message. The developer then confirms the fix from the usage data on responses, checking that cache reads continue after a correction.